The only in-house lawyer at a software company hears about a new AI rule from a newsletter and is puzzled that his legal plugin never mentioned it.

The explanation is that gap analysis in the `ai-governance-legal` plugin, from Anthropic's claude-for-legal repository, is manual. The `reg-gap-analysis` skill compares a regulation or guidance document with current policy and practice only when the user points it at one. To analyze the rule he just read about, he supplies it himself:

```
/ai-governance-legal:reg-gap-analysis [regulation]
```

For automated monitoring, the plugin's README says to pair it with the `regulatory-legal` plugin, if that plugin is installed. The plugin's `policy-monitor` does not fill this role, since it handles drift in the team's internal practice while the gap check handles incoming regulations.